Getting matter data into Claude, packaging the workflows lawyers run most often, and adapting Claude to how a particular firm or in-house team practices are three separate needs. Anthropic's guide "Claude for the legal industry" assigns a building block to each: the data arrives through Model Context Protocol (MCP) connectors, the common workflows come bundled as practice-area plugins, and the extension happens through an open-source ecosystem. Anthropic says these three connect Claude to the whole stack that legal work runs on.